**Beta headers with the Anthropic Terraform provider: do I set them myself?**

Usually not. Every resource type with `beta_` in its name, such as `anthropic_beta_agent` or `anthropic_beta_vault`, calls a beta API. When a beta header is required on all calls to that API, the provider adds it for you with no configuration.

You step in only for an additional header. A typical case is one argument that depends on its own beta header, beyond what the API as a whole requires. Put that header in the resource type's `betas` argument. This works only for types that have a `betas` argument, so check the type's reference page on the Terraform Registry for its arguments.